**What kind of job justifies an orchestration mode on the Claude API?**

*We answer quick lookups and also run deep research sessions, and I can't tell where this pattern fits.*

An orchestration mode gives the model permission, for a whole session, to delegate work to parallel subagents. In Anthropic's example, which runs on `claude-opus-5-6`, the mode directs the model to put maximum thoroughness behind each substantive request: scout the task itself first, then fan the work out by default. That fan-out has a price. One request can spawn many subagent conversations, which multiplies token usage, so keep the mode for work that earns the cost. Your deep research sessions are the plausible candidates. The mode is something you build, not an API parameter, and it needs a model and platform that support mid-conversation system messages.